**Claude 3.5 Sonnet as judge: what failed**

Claude 3.5 Sonnet, the judge in the recorded run of the Claude Cookbook guide "Retrieval augmented generation" (July 2, 2024), marked partly right answers as incorrect when they left out a critical piece of the reference answer. One answer named the text delta but not `input_json_delta`, the second of two streaming delta types, and it failed. Another gave the June 20, 2024 date for Claude 3.5 Sonnet's general availability but omitted the May 30, 2024 date for tool use. The judge also marked an answer incorrect when it contradicted the reference.